**We manage Claude Desktop for our team. Once someone approves an MCP tool for a scheduled task, can we make that approval expire after a while?**

Yes, in third-party (3P) deployments. Claude Desktop v2.7032.0 (2026-09-22) added `mcpScheduledTaskApprovalLifetimeDays`, which limits how many days a scheduled task in Cowork or the Code tab may reuse a lasting MCP-tool approval before it asks again. For example, this allows reuse for up to seven days:

```
mcpScheduledTaskApprovalLifetimeDays: 7
```

Watch one interaction: the lasting approval option is offered even while persistent tool approvals are turned off, so that other control does not hide it. To remove the lasting option, set the key to `0`.